An `organization` grant in the `anthropic_beta_rbac_role_permissions` data source, part of the public beta Anthropic Terraform provider, is a role permission whose resource is the organization. The vocabulary of the `action` field follows the resource, and for this kind it takes one of three forms. It can be a product-feature entitlement such as `chat`, an admin-panel permission entitlement matching `permission_*`, or a blanket capability-access mode, namely `capability_access_all` or `capability_access_all_ga`.